**Once an `mcp_tool_use` block shows up in a response, the call is done, right?**

*I assumed so, and my next Claude API request failed.*

Not necessarily. A server tool counts as still waiting to run whenever its `mcp_tool_use` or `server_tool_use` block has no result block. If your follow-up keeps it from running, you get `was found without a corresponding ... block`.

Read how the message ends. Either ``but no `<name>` tool was provided`` or `is not available after the last message` tells you that the request no longer defines the tool. `<name>` is the tool's name, such as `web_search`. Send the `tools` array from the earlier request again, and for your MCP tool, the same `mcp_servers` too.